# Troubleshooting: `user` Is Null in a Compliance API Project Document Response

**Symptom.** A script calls `GET /v1/compliance/apps/projects/documents/{document_id}` in the Claude API's Compliance API and reads the creator's email address from the response. It works for most documents, then fails on one because `user` is `null`.

**Cause.** The `user` field describes the person who created the document, and its type is object or null. When it is an object, it has two strings: `id`, the user's tagged (prefixed) identifier, and `email_address`.

```json
"user": {
  "id": "user_01WxYzAbCdEfGhJkMnPqRsTu",
  "email_address": "jane.doe@example.com"
}
```

It is null in either of two situations:

- The creator's account has been deleted.
- The creator is no longer a member of an organization that the key may read.

**Diagnosis.** A null `user` is a defined result in these cases. The response has five top-level fields (`id`, `content`, `created_at`, `filename` and `user`), and none of them reports which of the two situations applies.

**Fix.** Check `user` for null before reading `user.id` or `user.email_address`, and identify the document with fields that do not depend on its creator. The top-level `id` is the project document's own tagged identifier, for example `claude_proj_doc_01Qr8StUvWxYzAbCdEfGhJjK`. The `created_at` field is a date-time string for when the document was created, for example `2025-03-12T18:22:41.123456Z`.

**A related mix-up.** The top-level `id` names the document, while the `id` nested in `user` names a person. The example values show the difference in their prefixes, `claude_proj_doc_` and `user_`.